**Design Note: Making a Claude Itinerary Fit to Send to the Group**

*Goal.* A travel itinerary created by Claude will circulate among travel companions, so it should look polished, show the places it names, and remain open to changes.

*Visual standard.* Claude uses default formatting unless the prompt signals something higher. Comparing the document to a premium product is the trigger. Two phrasings that work are "Design this like something a high-end travel agency" and "Make this look like a magazine itinerary." Either one steers Claude toward sophisticated typography, professional color systems and polished layout. A longer brief can add that every design choice should serve both aesthetics and utility.

*Images.* Companions can preview places visually when the itinerary includes photos. The instruction that adds them is:

```
Include small thumbnail images at key locations with links to photo galleries.
```

Each thumbnail gives a quick look at a location, and its link leads to the full image set.

*Distribution.* Claude's output can reach the group in two forms. It produces artifacts that can be shared, and it produces files that open directly in a workspace such as Google Drive. Both let the organizer pass the itinerary around and collect input.

*Revisions.* After feedback arrives, the organizer can make adjustments directly in the file. The alternative is to revisit the chat with Claude, which can carry out additional research or make the changes, for instance when a companion proposes a neighborhood that the plan does not yet cover.